Cost, people and tools can each be bounded for Claude in Slack with a control that is enforced. To keep a member's personal connector from being used for their channel requests, block that connector under Organization settings › Connectors. To settle which people may use Claude Tag in the first place, set `Who can tag Claude`. To halt new work in a channel on cost grounds, rely on the Claude Tag spend limit, which takes effect as soon as either of its limits is reached.